A release engineer named Tomás works in a repository with the marketplace file at the top and several Claude Code plugins in subfolders. He wants to tag a release of one plugin and wonders whether he has to tell the tool where the marketplace listing lives.

He doesn't. `claude plugin tag`, which creates the git tag for a plugin release, takes the plugin directory as its `[path]` argument:

```bash
claude plugin tag plugins/formatter
```

If he leaves the path out, the command uses the current directory, so running `claude plugin tag` from inside the plugin's folder works too. To locate the marketplace entry, the command starts at the plugin directory and walks up through the parent directories until it reaches a `.claude-plugin/marketplace.json` that lists the plugin. It then checks that the entry and `plugin.json` agree on the version.